**Scopes in Claude Tag**

A scope in Claude Tag is the unit that customization attaches to: a single channel, a workspace, or the whole organization. Claude Tag, which puts Claude to work in Slack channels, is configured at these levels and not for individual users. Because access and behavior are set scope by scope, one agent can reach different systems and follow different guidance depending on which channel it is working in.